While reviewing a teammate's pull request based on the Claude Cookbook's MongoDB Atlas fraud-review agent, Sofia compares the agent's tools with the dictionary that ties tool names to Python functions. One tool, `escalate`, has no function, and she begins typing a comment that calls it a bug.

The omission is deliberate. In this Claude Managed Agents example, custom tools are executed by the host notebook, and `HANDLERS` maps only the five data tools, whose handlers wrap the MongoDB retrieval builders and the payment-mandate check `verify_mandates`. The `escalate` tool is absent from `HANDLERS` because the gate loop, the host code that deals with the paused session's tool calls, routes it to the human resolver instead of a handler. A person decides those risky cases. Sofia can drop the comment and leave `escalate` out of the map.